The choice of reviewed agents belongs to administrators in self-hosted Claude Managed Agents, and it doubles as a cost lever for risk detection. Risk detection reviews agent sessions by calling Claude Haiku 5.5, and the server's inference provider bills those calls. An administrator who narrows the selection to fewer agents brings that spend down. The separate daily limit of $2,000 USD at list prices is the other control.